A product manager at a small software company spends much of her day clicking through her team's project tracker and wishes she could simply say what she wants done. Her team plans its work in Shortcut, and she already talks to Claude for other tasks.

The Shortcut plugin, listed in the Claude marketplace at claude.com/marketplace/plugins/shortcut, fits this need. A plugin of this kind is added to Claude from its listing page, which has an "Add to Claude" link. The listing's headline is "Manage Stories, Epics, Docs, and Workflows in Shortcut," and it says the plugin manages stories, epics, iterations and docs with natural language. Once it is added, she can write a request in ordinary sentences to Claude instead of working through the tracker's screens herself.